Hannah, a people-analytics specialist at a bank, requested a month of Claude project activity in one call. The user figure is far below the sum of her daily exports, and some rows have no conversation figure at all.

Neither result is a fault in the Claude API's beta Get Chat Project Usage endpoint, `GET /v1/organizations/analytics/apps/chat/projects`, which serves Claude Enterprise organizations with a `read:analytics` key. In date-range mode, started by sending `starting_date`, `distinct_user_count` is recomputed as an exact distinct count over the whole window and is never a sum of per-day values. A person active on twelve days counts once, which makes it the number Hannah should report for monthly reach. `distinct_conversation_count` is null on aggregated rows where a distinct count cannot be computed, so her report should show those cells as unavailable rather than as zero.